While writing a setup script for a homework-grading prototype, a developer gets stuck: starting a session requires an environment ID, and she never created an environment. She runs self-hosted Claude Managed Agents with Docker Compose, where workers run each session in a sandbox container of its own.

The Compose stack has its own environment, and it names it `compose-sandbox`. Because the name is known, her script can fetch the ID with the `ant` CLI's beta environments command:

```bash
ENVIRONMENT_ID=$(ant beta:environments list --format raw \
  --transform 'data.#(name=="compose-sandbox").id' --raw-output)
```

The `--transform` expression selects the entry with that name and returns its `id`. The value then goes to `ant beta:sessions create` through `--environment-id "$ENVIRONMENT_ID"`. The script needs `ANTHROPIC_BASE_URL` and `ANTHROPIC_API_KEY` set for her server, or `ant` calls the hosted service.